`generateSignature` is the function that the zoom-rtms skill, in the partner-built Zoom plugin of anthropics/knowledge-work-plugins, uses to sign a manual WebSocket connection to Zoom Realtime Media Streams (RTMS). It joins the client ID, an ID value and the stream ID with commas, then returns a hex-encoded HMAC-SHA256 of that message keyed with the client secret. The ID value is `meeting_uuid` for meetings and webinars and `session_id` for Video SDK sessions.

```javascript
const crypto = require('crypto');

function generateSignature(clientId, idValue, streamId, clientSecret) {
  const message = `${clientId},${idValue},${streamId}`;
  return crypto.createHmac('sha256', clientSecret).update(message).digest('hex');
}
```